**Q: I saw `allowed_tools` inside `ToolChoice` in an MCP proposal. Is that what SEP-1577 shipped?**

No. That shape was a sketch of a possible follow-up in SEP-1577 (Sampling With Tools, created 2025-09-30). The idea was to merge `allowed_tools`, a way to enable or disable tools without breaking context caching, under the tool choice field, similar to what OpenAI did. The TypeScript sketch:

```typescript
interface ToolChoice {
  mode?: "auto" | "required";
  allowed_tools?: string[]
}
```

The `ToolChoice` that the SEP actually specified for Model Context Protocol sampling requests (`sampling/createMessage`, sent by a server to get a model completion from the client) has no such list:

```typescript
interface ToolChoice {
  mode?: "auto" | "required" | "none";
}
```

For anything changed since finalization, the current MCP specification is authoritative.